**Q: Our Google-managed Claude setup on Google Cloud has no workspaces. Does that rule out fallback credit?**

It doesn't. Fallback credit, the Claude Platform feature that lets a retry redeem a token from a refused request, is available in beta on Claude Models on Google Cloud (Google managed). Because that platform has no workspaces, the token is bound to your caller identity instead. Amazon Bedrock, including bedrock-runtime, binds it the same way, so send the retry with the credentials that the refused request used.

The remaining platforms are the Claude API, Claude Platform on AWS, Claude Models on Google Cloud (Anthropic managed) and Microsoft Foundry. Fallback credit is in beta on all of them, and its beta header is `fallback-credit-2026-07-01`.